**Where's the refusal reason when Claude stops midway, and will the fallback model think before continuing?**

*My `claude-opus-5` request was refused partway. I searched `content` for an explanation to filter out and found none.*

There's nothing to filter. In the fallback credit beta, when a refusal's token can continue the response, `content` holds only the model's output. The explanation sits in `stop_details.explanation`.

Whether thinking happens on the continued response depends on how the partial output ended. Thinking stays on only if it ended with a server tool result or an MCP tool result. With any other ending, the fallback model resumes the text directly. Don't edit `thinking` on the retry to influence this, since it's among the fields that must match the refused request, apart from limited exceptions.